**Writing a typed wrapper for the Connectors API. One ID type for all the path parameters, or more?**

Define two. A connector's `id` fills `{connector_id}`, while the `directory_connector.id` of a request or block fills `{directory_connector_id}`:

```http
GET /v1/organizations/connectors/{connector_id}
GET /v1/organizations/connectors/{connector_id}/rbac_roles
GET /v1/organizations/connector_requests/{directory_connector_id}
GET /v1/organizations/connector_requests/{directory_connector_id}/requesters
GET /v1/organizations/connector_request_blocks/{directory_connector_id}
```

The paths under `connectors` take the first kind, and the paths under `connector_requests` and `connector_request_blocks` take the second. Separate types keep a caller from passing one where the other belongs. Have the wrapper add `anthropic-beta: ce-connectors-2026-09-16` to every request, since the endpoints return 404 Not Found without it. The API is in beta for Claude Enterprise organizations and isn't available with HIPAA readiness enabled.